**`key_type` on a Claude API `APIKey` object**

The `key_type` field says what kind of API key an `APIKey` object describes in the Claude API. A value of `"user"` or `"service_account"` means the key acts as the user or service account named in the object's `principal` field. `"legacy_workspace"` denotes a key that has a Workspace and no `principal`. `"legacy_admin"` denotes an Admin API key, which has neither a Workspace nor a `principal`.